One person corrects Claude, Claude saves the correction, and afterwards the whole channel gets better replies. This happens in Claude Tag when the correction is saved in a public channel, because it is written to the channel's notes, which Claude uses for everyone there. Had the same correction been saved in a DM, it would have remained with that one person.